How much should a genealogy site charge for turning family records into written life stories? Its developer expects 20 million input tokens and 2 million output tokens a month on Claude Fable 5, and customers are happy to receive their story the next morning.

Claude Fable 5's prices per million tokens are:

| Item | Price |
| :-- | :-- |
| Input | $10 |
| Output | $50 |
| 5-minute cache write | $12.50 |
| 1-hour cache write | $20 |
| Cache read | $1 |

At base rates the month costs $200 for input and $100 for output, $300 in total. The Batch API takes 50% off both input and output, which brings the same work to $150. The three cache rows apply to prompt caching. The $1 read price is Claude Fable 5's own figure, since cache read rates differ by model.